**Q: Which skills pass the NCR between them in the claude-for-manufacturing plugin, and where is its shape defined?**

The shape is defined in the NCR contract, the file `shared/contracts/ncr.md` in the claude-for-manufacturing plugin of Anthropic's claude-plugins-official GitHub repository. NCR stands for nonconformance report. The `ncr-writeup` skill emits the report and the `root-cause-capa` skill consumes it. The contract is at version 4. Two chains depend on it: chain 2, which runs from inspection to CAPA, and chain 5, which runs from a supplier escape to an alternate source. Like the plugin's other handoff contracts, it is kept as its own file, separate from both the skill that produces the record and the skill that reads it.